**Keeping simultaneous Claude Code tasks from colliding**

To stop parallel Claude Code instances from editing the same files at once, remove the sharing. Suppose one instance is defining a resource and another is adding logging. Hand each of them a copy of the project, let them edit independently, and bring the finished changes into the main project with a merge afterward. This arrangement, one separate workspace per instance, is the solution to file conflicts, which arise because an instance doesn't know what the others are doing.